**Decision guide: closing an NCR with Claude for Manufacturing**

The `ncr-writeup` skill of the Claude for Manufacturing plugin maintains a Quality Register, a page listing the site's nonconformance reports (NCRs), one row each. These questions settle what the skill tells Claude to do about closing one.

**Has the user asked for the close?** If not, nothing is closed. In the skill's words, "Closing is the user's decision, never this skill's."

**The user said "close NCR-2026-0141" and the register is reachable.** Claude reads that row, sets `status: closed`, fills in `closed_at` and `closed_by` as the user gave them, and republishes. The NCR drops out of every open count and moves to the closed section.

**The register cannot be read or written on this run.** The close was not recorded, and Claude is to state that plainly: "NCR-2026-0141 was not closed in the register: [reason]. The Quality Register was not updated." An NCR that was not written closed must never be reported as closed. Changing the page by hand is not an alternative, because the register has no in-page editing.

**Does a successful close finish the NCR everywhere?** It does not, and Claude is told to say so. The close applies to the register alone, and the NCR in the plant's quality system is closed by whoever owns it. This follows from the register's limited role: it is not a system of record and not an approval gate, it carries each NCR by reference instead of holding the document, and nothing in it reaches a customer. Its banner states the limit: "Tracks NCRs run through this plugin since [date]. Not your full quality library." Without that banner, a manager reading "3 open" would assume the count covers everything.